# Why Escape may not exit or close a Claude artifact

If Escape won't bring you out of a Claude artifact's content, look at the top of its panel. Controls there for viewing the code, copying the content, or downloading it mark a legacy artifact, which lacks that way out. If instead you find no panel to close, the artifact may be on its own page, opened from the Artifacts tab. The full Escape sequence, ending with the panel closing, belongs to new artifacts opened from a conversation.